**Briefing: funnel conversion thresholds in the growth-pulse skill**

Funnel conversion is one of the views that the growth-pulse skill in Anthropic's small-business plugin grades with green, yellow and red statuses. The skill's thresholds file sets default cutoffs for four funnel measures, and all of them are meant to be tuned to the owner's targets.

**Lead volume.** The comparison is with the prior period. Flat or growing volume earns green, a fall of 0% to 20% earns yellow, and a fall of more than 20% earns red.

**Win rate.** Red begins below 10%, yellow spans 10% to 20%, and green starts at 20%. The file marks that green line "confirm with owner", noting that the figure varies enormously by industry.

**Stage drop-off.** This measure looks at how much of what enters a funnel stage is lost there. The funnel stays green as long as no single stage loses more than 50%. One stage losing 50% to 70% makes it yellow, and one stage losing more than 70% makes it red. According to the file, a red drop-off is almost always the highest-value finding in the pulse, the skill's report.

**Response speed.** The statistic used is the median time to first response. Under 1 hour is green, 1 to 24 hours is yellow, and over 24 hours is red. The file singles this measure out as deserving attention out of proportion to its size. It gives two reasons: inbound leads go cold fast, and response speed is the cheapest item on the list of thresholds to fix.